`print_transcript` is a function in the Claude Cookbook's Deepgram notebook (Python, published April 10, 2024) that displays a Deepgram transcript sentence by sentence. It reads the JSON file named in the `OUTPUT` variable, which is set to `transcript.json`, splits the transcript string on `"."`, and prints every piece with a period added back.

```python
import json

OUTPUT = "transcript.json"

def print_transcript(transcription_file):
    with open(transcription_file) as file:
        data = json.load(file)
        result = data["results"]["channels"][0]["alternatives"][0]["transcript"]
        result = result.split(".")
        for sentence in result:
            print(sentence + ".")

print_transcript(OUTPUT)
```

The file must already be in the notebook's content directory.